Selecting **Unlink** in the Claude Console, then confirming, permanently ends a sign-in connection, the lasting link between an app and a user's Claude account in the beta for signing in with Claude. The action sits in the menu of the connection's row on the app's **Overview** tab. Pick the row whose ID matches the most recent **Connection ID** listed for the user's `sub` on the **User events** tab. When no such ID turns up, ask the user to unlink on claude.ai.